**A user says auto-connect to an MCP server failed a dozen times today, but I find only one event. Is the Compliance API dropping data?**

That can be normal behavior. The activity `mcp_server_managed_auth_token_exchanged` in `GET /v1/compliance/activities` reports the outcomes of users' attempts to obtain an access token for an MCP server through enterprise managed authorization (auto-connect). Repeated failures with the same cause may be reported once until the cause changes, so the event count can be lower than the attempt count. Requests refused before a token exchange is attempted are also left out, with two exceptions: the "connector_scope_not_granted" and "identity_assertion_refused" failures, which are described by the `error_type` field, are reported even though no exchange was attempted.